**SDK retries for 529 `overloaded_error`**

The 529 `overloaded_error` status is one that the SDK retries on the developer's behalf. This matters for fallback credit, the Claude Platform beta for retrying a refused request on another model, since one of its token errors uses that status: `fallback_credit_token: redemption temporarily unavailable`. The message signals that the credit token can't be checked at the moment. The needed action is resending the same request with the same token within the 5 minutes, and the SDK's retry of this status covers it.